# Incident review: a replayed refresh token disconnected a customer

**Feature:** Linked billing, in the Claude Platform OAuth beta on the Claude API. Our app bills a customer's usage to that customer's own Claude organization through a connection they approved.

**What happened.** A background job read an old refresh token from a stale cache and presented it several minutes after its first use. Reusing a refresh token more than 30 seconds after first use ends the connection. Within about 10 seconds, which is the typical delay, requests billed to the customer were refused with `user_profile_billing_not_authorized`. Some calls that carried the ended connection's access token returned `401 authentication_error` instead, and the on-call engineer first filed them as a separate fault.

**Why the customer was surprised.** This ending sends the customer no email. The same is true when an Admin of our organization unlinks a customer in the Console, when we remove the approving test user from **Test users**, and when an app is deleted, which ends all of its connections at once. Re-approval with other scopes is also silent, but it swaps in a new connection and the customer remains linked.

**Recovery.** The customer's profile showed **Unlinked** on our User profiles page. We asked them to approve again and linked them with the same profile.

**Actions.**

- Handle both errors as possible signs of an ended connection.
- Schedule our own check of whether customers are still linked. When a customer unlinks us, Anthropic sends us neither a webhook event nor an email.
- Notify the customer from our product whenever we unlink them. Even where Anthropic normally sends an email, sending and delivery aren't guaranteed, and some organizations receive none.